**Forward proxy: three MCP tunnel setup errors to trace to it**

A forward proxy between MCP tunnel setup and Anthropic has to pass the `anthropic-beta` header. In Claude Enterprise, that is the first check on a 401. On a 404 with any message other than `Tunnel not found`, check the header and use images that passed release verification. The third error, `certificate signed by unknown authority`, is resolved with the forward proxy instructions reached from "Choose what the forward proxy inspects"; at **Continue the deployment**, take the case for a failed setup.